**Q: My Claude Messages API stream handler only expects text or a tool call when a block starts. Are those the only two options?**

No, there are twelve. The `content_block` field of a `content_block_start` event can hold any of these object types:

- Text and thinking: TextBlock, ThinkingBlock, RedactedThinkingBlock
- Tool use: ToolUseBlock, ServerToolUseBlock
- Web results: WebSearchToolResultBlock, WebFetchToolResultBlock
- Code execution results: CodeExecutionToolResultBlock, BashCodeExecutionToolResultBlock, TextEditorCodeExecutionToolResultBlock
- Others: ToolSearchToolResultBlock, ContainerUploadBlock

A handler built only for TextBlock and ToolUseBlock covers two of the twelve. If you are typing the event yourself, model `content_block` as a union of all twelve types, and remember that the same event also carries a numeric `index` alongside the block.